Which instrument produced the data, who made it and which parts it contains are recorded in a required part of every output in the Allotrope Simple Model (ASM), the JSON-based standard for laboratory instrument data. The main instrument's serial goes in `equipment serial number`, the vendor's name in `product manufacturer`, and sub-components like probes and pods in an array called `device document`. The instrument-data-to-allotrope skill in Anthropic's bio-research plugin calls this required part the device system document.